A tabletop-game publisher wants one errata sheet compiled from months of playtester notes. Its developer wrote a loop that reads the agent's draft, spots missing entries and sends back "try again".

Claude Managed Agents, where Anthropic hosts the agent loop and each run is a session, already does this work. For a job with a single deliverable, the default way to start the session is a `user.define_outcome` event that carries a rubric, meaning a list of explicit criteria that can each be graded independently. "A CSV with a page number and a corrected rule text in every row" qualifies; "a good errata sheet" does not. The harness then iterates on the work and grades it until the rubric passes, so the retry loop can go.

A session gets one kickoff, never two. Once `user.define_outcome` starts it, the developer does not also send a `user.message` kickoff.